**Q: Of the productivity numbers Claude Code reports, I'd guess pull requests are the most trustworthy. True?**

True, according to the Claude Code ROI guide in the anthropics/claude-code-monitoring-guide repository. The telemetry metric `claude_code.pull_request.count` measures pull requests (PRs) created during Claude sessions, and the guide rates it high reliability. Its reasoning is that PR count is a strong indicator of feature completion and development velocity. Among the guide's three core productivity metrics, it is the only one rated high: `claude_code.commit.count` is rated medium, and `claude_code.lines_of_code.count` is rated low.